An organization running Claude Code through Amazon Bedrock, Google Cloud, or Microsoft Foundry can have the same admin cap on the effort level, because Anthropic says the cap holds on every provider, these three included. Admins turn the cap on with the Claude Code setting `maxEffortLevel`, which exists to keep spend predictable.